Suppose your OpenTelemetry collector requires mutual TLS and Claude Code exports to it over OTLP using `http/json` or `http/protobuf`. Claude Code has to present its own certificate, and it has to trust the certificate authority that signed the collector's certificate. Trust in the collector's CA comes from `NODE_EXTRA_CA_CERTS`. The client's side comes from `CLAUDE_CODE_CLIENT_CERT` for the certificate and `CLAUDE_CODE_CLIENT_KEY` for the key, with `CLAUDE_CODE_CLIENT_KEY_PASSPHRASE` added optionally. These names cover metrics, logs, and traces (beta) alike on the HTTP protocols.